**Replacing a spreadsheet of stuck jobs**

After each deploy, a few quote requests at a landscaping company seem to hang. A worker grabbed them, was restarted before confirming receipt, and left them in limbo. The developer tracks them in a spreadsheet and chases them by hand.

The SDK work poller for self-hosted Claude Managed Agents environments (beta) can take such items back. The poller, `work.poller()` in Python (TypeScript: `new WorkPoller()`; Go: `environments.NewWorkPoller()`), polls the work queue and gives the loop each claimed session. Its `reclaim_older_than_ms` option (TypeScript: `reclaimOlderThanMs`; Go: `ReclaimOlderThanMs`) reclaims work items that were claimed but never acknowledged within the given number of milliseconds.

Setting `reclaim_older_than_ms=30000`, for example, reclaims items that went 30 seconds without acknowledgment. The unit is milliseconds, so a value of 30 would mean a small fraction of one second.